**Tasks a Zoom plugin contributor can give to Claude**

Searching docs, forums and GitHub for information is one job that a contributor to the Zoom Developer Platform Agent Skills can hand to Claude. Others are producing a first version of skill content from templates, generating code snippets, checking that skills are consistent with one another, and making sure the markdown is correct. The five tasks are labeled research, drafting, code examples, cross-referencing and formatting in CONTRIBUTING.md of the partner-built Zoom plugin (anthropics/knowledge-work-plugins), which also says AI-generated content should always be checked against official sources.